**`prompt.md` frontmatter in a plugin eval case**

The frontmatter of `prompt.md`, the block between `---` lines at the top, configures a Claude Code plugin eval case. It sets `max_turns`, `timeout_seconds`, `model`, `tags`, and `allowed_tools`, which cover the run's limits, the model, the case's tags, and the tools the case may use. The prompt follows below it:

```markdown
---
max_turns: 10
allowed_tools: [Read, Glob, Grep, Skill]
---

Write me a commit message for this change: I renamed getUser to fetchUser and updated the three call sites.
```